Stealing both MCP tunnel tokens in transit, or taking an Owner's claude.ai session, is enough to add a certificate authority (CA) to a Claude Enterprise tunnel and then receive the organization's requests. The two tokens are the connect token and the setup token, and an Owner can create each of them. Encryption from Anthropic to your proxy, the TLS session, gives no protection against this. One system positioned to carry out either theft is Anthropic's content delivery network (CDN), if it's compromised.